A freelance developer is connecting two business systems for a client through Tray. He spends his day in an AI-assisted code editor and loses his place whenever he switches windows to look up how a service links in, set up its sign-in details, or see whether the link works.

The Claude marketplace listing for the Tray iPaaS plugin speaks to that switching. According to the listing, users can "Research connectors, configure authentication, and test integrations without leaving your AI IDE." An IDE, or integrated development environment, is the editor where he writes code. By the listing's account, all three jobs happen there: researching the connectors, configuring the authentication, and testing the integration.

He first asks the client where the Tray workspace is located, because the listing states that Tray iPaaS is for Tray workspaces in the US region.